No pin, a successful upload, and yet the plugin's served version has not moved: the Claude Enterprise Plugins API rarely produces this result. One circumstance is a version saved in claude.ai that is still awaiting its scan when your upload arrives. Your files are stored, so you can promote them yourself, at the price of turning the plugin into a pinned one whose future uploads wait to be chosen. The promotion is a `POST /v1/organizations/plugins/{plugin_id}` request that sets `served_version_id` to the `id` of your new version.